Marisol leads a team whose Model Context Protocol (MCP) client is written with an SDK that is neither the Python one nor the Go one. Planning next quarter's work, she wants to know whether the move to a single default schema version will cost her team any effort.

SEP-1613, an MCP proposal created on 2025-10-06 with Final status, made JSON Schema 2020-12 the default dialect for embedded schemas such as tool `inputSchema`. It listed the Python SDK as already compatible and the Go SDK as having implemented 2020-12. For other SDKs it said that updates might be required, while expecting straightforward or out-of-the-box options to exist.

Marisol should therefore verify 2020-12 support in her SDK rather than assume it, since the proposal requires clients to support at least 2020-12. The current MCP specification holds the authoritative requirements.